Context first, typed input second: that argument order applies to the action methods of a custom driver for Claude's browser use tool, including `navigate`, `screenshot`, and `left_click`. Method names do not change between the Python and TypeScript SDKs, so TypeScript code also writes `left_click` with an underscore, prefixed by `protected override async`. The input type differs per action, while the context is a `BetaToolsetCallContext`. These methods belong on a subclass of the beta class `BetaAbstractBrowserToolset20260801`; `self.backend` stands for your automation wrapper.

```python
def left_click(
    self, context: BetaToolsetCallContext, input: BetaBrowserLeftClickInput
) -> None:
    self.backend.click(input.target, input.tab_id)
```